"I can already get a contract signed," says Devon, an operations director at a freight brokerage. "My trouble is everything around the signature. Is there something for Claude that is meant for more than the signing step?"

The Docusign plugin in the Claude marketplace is pitched at that need. According to its listing, the plugin simplifies contract management with intelligent automation powered by Docusign. The listing draws the same line Devon does, inviting users to "Go beyond simple execution to make complex agreement workflows effortless." That wording is the listing's own claim about the plugin.

The listing supports the claim with specifics: natural-language access to agreement data, insights like renewal dates and key obligations, and automated workflows. Devon can read the description at claude.com/marketplace/plugins/docusign and add the plugin with the "Add to Claude" button.